After a hackathon, Fatima is left with dozens of leftover test objects from her team's agent experiments. She starts a Rust cleanup program with one generic trait that has both a "shelve" and a "remove" operation, and it will not fit every object type.

The Anthropic Rust SDK's beta Managed Agents accessors, under `client.beta()`, differ in which of `archive` and `delete` they offer:

| Accessor | `archive` | `delete` |
| --- | --- | --- |
| `vaults()` | yes | yes |
| `vaults().credentials()` | yes | yes |
| `memory_stores()` | yes | yes |
| `deployments()` | yes | no |
| `sessions().threads()` | yes | no |
| `sessions().resources()` | no | yes |

Vaults, their credentials and memory stores leave the choice to her. Deployments and session threads can only be archived, and session resources can only be deleted. Fatima splits her trait in two and implements each half only where the method exists.